**Q: Get User on the Claude API: version header required? What value?**

The header is `anthropic-version`, and on this endpoint it is optional. Get User (`GET /v1/organizations/users/{user_id}`), the beta organization endpoint that retrieves a member of your organization by user ID, defines it as an optional string. Anthropic's curl example for the call does include it, with the value `2026-10-21`:

```bash
curl https://api.anthropic.com/v1/organizations/users/$USER_ID \
    -H 'anthropic-version: 2026-10-21' \
    -H "Authorization: Bearer $ANTHROPIC_API_KEY"
```

To match that example, send `anthropic-version: 2026-10-21` as written, together with the `Authorization` header that carries your API key.